The command-development skill, part of the plugin-dev plugin in the anthropics/claude-plugins-official repository, gives four best practices for bash commands used inside Claude Code slash commands, which are Markdown files holding prompts that Claude executes. First, limit scope in the `allowed-tools` frontmatter field by writing `Bash(git:*)` instead of `Bash(*)`. Second, keep commands safe by avoiding destructive operations. Third, consider what happens when a command fails. Fourth, keep commands fast, since a long-running command slows invocation.

```yaml
---
allowed-tools: Read, Bash(git:*)
---
```